A developer building a home-repair advice chat marks the newest customer message for reuse on every exchange. On the tenth exchange she wonders whether the spots she marked earlier have become useless, and whether reuse only begins once a conversation reaches some final form.

In multi-turn prompt caching on the Claude API, those spots are `cache_control` breakpoints, and the earlier ones remain valid read points, meaning places from which a cached prefix can still be read. Cache hits therefore accrue incrementally as the conversation grows. She continues marking the last content block of the latest user turn, shown here in pseudocode:

```
messages[-1].content[-1].cache_control = {"type": "ephemeral"}
```

Each new request reuses the conversation prefix that came before it. The condition is that the earlier bytes stay the same, since a change invalidates all breakpoints at or after its position.